Agent Skills on Microsoft Foundry are available through the Messages API and cover all models. One hosting condition applies: the deployment must be a Hosted on Anthropic deployment. Agent Skills are packages of instructions, metadata and optional resources that Claude uses when they fit a request, so a Foundry user planning to rely on them should first confirm how the deployment is hosted.